AI Detection and Response (ADR) is a product that Uber open-sourced. It is designed to gather real-time telemetry and take real-time action in the agent harnesses that Uber deploys. Philip Martin, Uber's Chief Information Security Officer, described the open-sourcing as recent in an interview Anthropic published on October 13, 2026, while discussing Uber's work on deploying AI safely within the company.